# State between commands in Claude Code's Bash tool

The Bash tool is how Claude runs shell commands in Claude Code, including builds, tests, and `git` operations. Separate commands do not share a shell process, so a later command does not inherit everything an earlier one did. Two kinds of state can survive: Claude's working directory and the setup taken from your shell startup file.

## Working directory

A `cd` that Claude runs in the main session affects later Bash commands only when three conditions all hold:

1. The command exited with code 0.
2. The command was not left running in the background.
3. The command ended inside the project directory or an additional working directory.

Take a project with a `packages/api` folder. If `cd packages/api` succeeds, the next command starts in that folder. If `cd packages/api && npm test` exits with a nonzero code, the directory change is not carried forward.

The third condition has its own visible outcome. By default, when the command ends outside those directories, Claude Code returns to the project directory and appends `Shell cwd was reset to <dir>` to the tool result. Setting `CLAUDE_BASH_MAINTAIN_PROJECT_WORKING_DIR=1` turns the carry-over off.

## Shell setup

Claude Code sources your shell's `~/.zshrc` or `~/.bashrc` in a non-interactive shell and captures the aliases, functions, and shell options it finds there. Bash tool commands then run with those captured definitions, which is why a function from your startup file can be available to each command even though the commands run in different shell processes.